## `tool_use` and `pause_turn`: the two continuing stop reasons

`tool_use` and `pause_turn` are the only `stop_reason` values that mean a turn continues when an application mirrors (copies) the history of the streaming beta tool runner in the Claude API's Python SDK. The check comes after the assistant turn from `stream.get_final_message()` has been appended. Every other value ends the loop on the spot.

```python
message = stream.get_final_message()
history.append({"role": "assistant", "content": message.content})
if message.stop_reason not in ("tool_use", "pause_turn"):
    break
```

After that `break`, `generate_tool_call_response()` must not be called for the turn, because it executes the tools.